A developer has two prompts for Claude Opus 5 (`claude-opus-5`): a brief instruction of 450 tokens and a longer briefing of 2,000 tokens. Only the longer one is eligible for prompt caching, because this model caches prompts of 512 tokens or more. The short instruction is 62 tokens under the line. That 512-token threshold is called the minimum cacheable prompt length for Claude Opus 5.